Clarify, a CRM (customer relationship management) plugin in the Claude marketplace, covers lead discovery as well as existing records. Its listing says users can find new leads that match their ICP, or ideal customer profile, and import them directly from the conversation. Two of the tools listed for the plugin are named for these steps: `find-leads` and `import-leads`.